**Data access in Claude for Financial Advisors**

Claude for Financial Advisors limits Claude's reach to the systems that the advisor connects, and Claude uses the access the advisor already has in those systems. Each platform stays the system of record for its own data. On the question of training, Anthropic says that on Team and Enterprise plans it does not train its models on customer data by default.